A company that already builds on AWS has three routes to consider: Amazon Bedrock, Amazon Bedrock (bedrock-runtime), and Claude Platform on AWS. On Google Cloud there are two, since Claude Models on Google Cloud comes as Google managed and as Anthropic managed. Microsoft Foundry adds one more route, and the Claude API brings the count to seven. Together these make up the full set of platforms offering the legacy model Claude Opus 4.8.